Typing "how to write better instructions" into Claude Academy's search box, a product manager named Ife gets relevant pages that don't contain her exact words, and she is curious how that works and where her text goes.

The clue is a line under the box: "Search finds the most relevant pages for what you're looking for." It means semantic search is active, matching pages by meaning and not only by keywords. Her search text is sent as she types to Google Cloud, one of Anthropic's service providers, and the result is used to rank pages.

Anthropic doesn't log the text or save it to a database. The search service does hold recent searches in memory so it can answer repeats faster.